# Specification: normalizing Compliance API activities for a SIEM

This specification covers a forwarder that pulls `Activity` objects from the Claude Compliance API's Activity Feed and prepares them for a security information and event management (SIEM) tool such as Microsoft Sentinel, Splunk, Cribl or Datadog.

**Input.** The forwarder calls `GET https://api.anthropic.com/v1/compliance/activities` until `has_more` is `false`. It saves the final response's `first_id` and sends it unmodified as `before_id` next time to collect newer activities. Backfill runs save `last_id` and send it as `after_id`.

**Rule 1: branch on `actor.type` before touching actor fields.**

| `actor.type` | Handling |
| --- | --- |
| `user_actor` | Read `actor.user_id` and `actor.email_address` |
| `api_actor` | On `compliance_api_accessed` activities, read `actor.api_key_id` |
| `anthropic_actor`, `scim_directory_sync_actor` | Expect no `actor.ip_address` or `actor.user_agent` |

Those last two types are examples; other types may also omit the IP address and user agent.

**Rule 2: emit join keys where present.** `actor.user_id` pairs with the identity provider's stable user identifier, and `actor.email_address` with directory email when a stable ID is unavailable. `actor.ip_address` pairs with network, VPN and endpoint logs. `actor.user_agent` pairs with endpoint and device inventory and reveals the client app. `created_at` allows time-window correlation with any source.

**Rule 3: forward access records.** Most Compliance API calls produce a `compliance_api_accessed` activity, showing who queried compliance data and when. The parameter `activity_types[]=compliance_api_accessed` narrows a query to them, and `actor.api_key_id` attributes each access to one Compliance Access Key or Admin API key.

**Known limit.** Certain calls, successful ones included, generate no activity. Reports must not present a quiet period as proof that no one queried the data.